A freelance translator relies on claude.ai every working day. She would like to adjust how the site measures her visits, but she worries that the measuring might be required for the service to be delivered at all.

The cookies in question are Anthropic's analytics cookies, and they are not necessary to deliver Anthropic's Services. Their role is to enhance the performance of the Services, for example by analyzing website traffic or performance, or by helping Anthropic understand how people interact with the website or Services. That separates them from necessary cookies, which cover basics such as authentication and security and cannot be refused.

To control how and when her personal data is shared or used, she can click "Settings > Help > Your privacy choices" in the overflow menu of claude.ai, or enable global privacy controls in her browser.